Sofia is the founder of a startup making a lightweight coding environment for robotics hobbyists. Her users see AI suggestions in a side panel and must copy them into their files. She wants what modern code editors offer: describe a change, and see it made in the project.

Claude's Text Editor Tool suits this kind of product. It makes it possible to build AI-powered development tools in which a user asks for code changes and has them implemented directly in the file system. The tool lets Claude view files and directories, replace text, create files and insert text at specific line numbers.

Her team supplies the version that matches the model, `text_editor_20250728` for Claude 4 and later or `text_editor_20250124` for earlier Claude models. They also write the functions that perform Claude's requested operations, because Claude includes only the tool's schema.